A statistician, Henrik, has been asked to put error bars on some published agent timings. His first concern is whether the tasks can be treated one at a time or have to be redrawn in groups.

The data comes from `sweep.jsonl` and `baseline.jsonl` in the Claude Cookbooks latency optimization results, where each line is one task attempt. Four fields describe the task on a line:

- `task`: the task's id.
- `type`: its job.
- `level`: its level.
- `cluster`: the group of tasks redrawn together.

The last one answers his question. When tasks are independent, `cluster` holds the task's own id, so each such task forms a group by itself. Henrik can therefore redraw by `cluster` throughout, and use `type` and `level` to break results down by job and by level. The `Sweep` in the cookbook's `latency_stats.py` reads all four fields.